**Do not compute the Ed25519-style key ID for transparency log keys**

A verifier adapted from Ed25519 signed-note code may derive a key ID that depends on the name. That is the wrong rule for the beta Access Transparency transparency log in the Compliance API. Here the 4-byte selector comes from key bytes alone, as in the ECDSA note-verifier encoding, and stays the same whatever the origin. Take SHA-256 over the DER `SubjectPublicKeyInfo`: all 64 lowercase hex digits are the `fingerprint`, and the leading 4 bytes, good for selection but not as an identity, are the `key_hash`.